**What a tool loop returns to the Claude API when Claude reasons**

An application that lets Claude call tools over several requests does not have to give up Claude's reasoning, because the two features can be combined. The combination adds a job to the loop: response blocks tied to the reasoning go back to the Claude API as the loop continues. Those blocks are called thinking blocks, and the overall pattern is thinking with tool use, available on the Claude models that support thinking, such as `claude-opus-5-5`.